A data engineer's nightly import loads Claude activity into a warehouse table. It ran fine on rows where people gave permission, then failed on a not-null constraint the first time someone took a permission back.

The two events have different shapes in the Claude Compliance API feed, `GET /v1/compliance/activities`. A `user_consent_revoked` activity records that a user revoked a previously granted consent for a specific entity. In `user_consent_recorded`, the activity for granting consent, `consent_type`, `entity_id` and `entity_type` are required. In `user_consent_revoked` all three are optional and nullable, and there is an extra optional, nullable `consent_id`. His table needs nullable columns, and his Python loader should tolerate missing keys:

```python
fields = ("consent_id", "consent_type", "entity_id", "entity_type")
row = {name: activity.get(name) for name in fields}
```